An engineering manager at a game studio wants to know which people and services called Claude most last month. The developer planned to download everything and sort it locally.

Sorting is already done by the Usage and Cost Analytics API, which is in beta. It ranks rows across the whole requested range by the metric named in `order_by`, and the largest come first by default. Adding `order=asc` flips the ranking so the lightest consumers lead. On the usage endpoint the default metric is `total_tokens`, and `requests` is another accepted value.

This Python SDK call groups by `actor`, the identity each request is attributed to, and returns the busiest callers first:

```python
client = anthropic.Anthropic()

rows = client.beta.organization.analytics.usage.list(
    starting_at="2026-09-01T00:00:00Z",
    ending_at="2026-10-01T00:00:00Z",
    group_by=["actor"],
    order_by="requests",
)

for row in rows:
    print(f"{row.group.actor}: {row.usage.requests}")
```